**My citations quote the entire article**

*Each article goes into a Claude API search result as one big string, and the cited text that comes back is the whole thing. How do I get tighter quotes?*

Split the article into logical text blocks. The `content` array of a `search_result` block can hold several, and a citation covers whole blocks, so smaller, focused ones give Claude finer citation boundaries. With everything in a single block, each citation returns the full text.

```json
"content": [
  { "type": "text", "text": "Authentication: All API requests require an API key." },
  { "type": "text", "text": "Rate Limits: The API allows 1000 requests per hour per key." }
]
```

A citation's `start_block_index` and `end_block_index` identify the blocks it covers, and `cited_text` contains exactly the text of those blocks.